Managing DAGs, triggering them, reading task logs and monitoring system health are the four Apache Airflow functions that one Claude plugin reaches through REST API integration, which its listing calls full. A DAG is Airflow's definition of a pipeline. The component that supplies this connection is an Airflow MCP (Model Context Protocol) server, and it is included in Astronomer Data Agents, a plugin in the Claude marketplace.